**Showing Claude's reply live in a Python terminal**

A Python script that should print Claude's answer piece by piece needs partial messages from the Claude Agent SDK and a loop that picks out text chunks. The event and its delta are read with `.get()`, and `print` uses `end=""` and `flush=True` so chunks join up and appear immediately. The class that `isinstance` tests for is `StreamEvent`, which comes from `claude_agent_sdk.types`. The loop runs inside an async function:

```python
from claude_agent_sdk import query, ClaudeAgentOptions
from claude_agent_sdk.types import StreamEvent

async def stream_response():
    options = ClaudeAgentOptions(include_partial_messages=True, allowed_tools=["Bash", "Read"])
    async for message in query(prompt="List the files in my project", options=options):
        if isinstance(message, StreamEvent):
            event = message.event
            if event.get("type") == "content_block_delta":
                delta = event.get("delta", {})
                if delta.get("type") == "text_delta":
                    print(delta.get("text", ""), end="", flush=True)
```